PR Steward, the Claude Code feature that watches GitHub pull requests, doesn't start on its own when `github-actions[bot]` is the pull request's author. It says so in a comment: `PR Steward didn't start: it doesn't start by itself on a pull request from github-actions[bot]`. To get it working on that pull request, comment `@claude steward` there.